A Security posture activity that becomes queryable days after its `created_at` falls outside the 4-hour window of frequent scheduled reads of the Compliance API Activity Feed. To cover delays of up to 14 days, an integration with a security information and event management (SIEM) system widens the look-back to 15 days and runs its usual read loop that way once per day. This run is called the daily re-read.